The Claude Enterprise Analytics API changes two field names in Claude API version `2026-10-21`. In the per-user usage report and the per-user cost report, `actor.email` is gone and `actor.email_address` is used instead. In the activity summaries response, `summaries` is gone and `data` takes its place.